Claude Opus 5.6 costs exactly what its predecessor, Claude Opus 5.5, costs on Claude Platform: $4 per million input tokens (MTok), $20 per MTok of output, and $0.20 per MTok for prompt-cache reads. It is the current Opus and the default Claude model. The context window holds 1M tokens, and a response can reach 128K output tokens. Thinking is always on for Claude Opus 5.6, and the `effort` setting defaults to `medium`.